A graduate student is refactoring simulation code with Claude Code, and the last three exchanges followed an approach he has now rejected. He wants them out of the conversation without paying much to remove them.

Lydia Hallie's article "Maximizing the value of your Claude Code sessions" recommends `/rewind` to just before those turns instead of `/compact`. The difference lies in the prompt cache, the server's saved state for the unchanged beginning of a request, which has to match from the very start forward.

Rewinding only cuts turns off the end of the conversation. Everything before them is still cached, so it costs nothing. Compacting, which replaces the conversation with a shorter summary, rewrites the whole conversation, so it always costs something. For a wrong turn that happened recently, the student runs `/rewind` and picks up from the last point he wants to keep.